A "Brief me" button in an engineering team's repository browser should put an agent to work, and a text box below it should let people adjust the task later. In Claude Managed Agents (beta), both jobs belong to `user.*` events, which an application sends to start a session's work and steer it as it progresses. The button sends a `user.message` whose `content` is a list of blocks. With the Python SDK:

```python
client.beta.sessions.events.send(
    session.id,
    events=[
        {
            "type": "user.message",
            "content": [{"type": "text", "text": "Summarize the repo README"}],
        },
    ],
)
```

The text box sends another `user.message` to the same session to continue the work. If the app displays the replies live, it opens the session's event stream before sending, because a stream delivers only events emitted after it opens.